Haiku with prompt caching had the lowest price of any configuration in the model and effort sweep of "Cost Optimization on the Claude API," a Claude Cookbook notebook published August 9, 2026. It cost about $0.02 per task, or $189 to $200 per 10,000 tasks. On the insurance-claims eval, however, Haiku passed just 7 of 10 claims in its first trial and 4 of 10 in its second, which fell short of the notebook's 10/10 quality bar.